**Finding out why a tool server didn't connect**

An on-call engineer named Viktor sees that his agent's database tools are unavailable. His log says only "failed", and he wants the reason, the server version and the tools on offer.

Each `McpServerStatus` from `ClaudeSDKClient.get_mcp_status()` in the Python Agent SDK may carry five optional fields beyond `name` and `status`:

- `serverInfo`: the MCP server's name and version, as `{"name": str, "version": str}`
- `error`: the error message if the server failed to connect
- `config`: the server's configuration, an `McpServerStatusConfig`
- `scope`: the configuration scope
- `tools`: the tools that the server provides, each with `name` and `annotations` fields

Any of these may be missing, so Viktor reads them with `.get()`:

```python
def report(server):
    info = server.get("serverInfo", {})
    print(server["name"], info.get("version"), server.get("error"))
    print(len(server.get("tools", [])), "tools")
```